Owen builds internal dashboards and browses only with Microsoft Edge. Claude Code won't connect to it even after reconnecting and restarting, so he went looking in Google Chrome's folders for a setup file, which told him nothing about Edge.

Edge is a supported browser for Claude Code's Chrome integration through the Claude in Chrome extension, and it has its own place for the native messaging host configuration file that Claude Code installs on first setup. When the connection keeps failing, Owen confirms that the entry exists here:

* **macOS**: `~/Library/Application Support/Microsoft Edge/NativeMessagingHosts/com.anthropic.claude_code_browser_extension.json`
* **Linux**: `~/.config/microsoft-edge/NativeMessagingHosts/com.anthropic.claude_code_browser_extension.json`
* **Windows**: `HKCU\Software\Microsoft\Edge\NativeMessagingHosts\` in the Windows Registry

The file name is the same one that Chrome uses. Only the directory, or the registry key on Windows, is specific to Edge.